Running a skill from Java against the Claude API involves a request and then a download. The request goes to the non-beta `client.messages()` path and is assembled from `SkillParams`, `ContainerParams` and the code execution tool class `CodeExecutionTool20260521`. Afterward, the application retrieves what the skill wrote by passing the output's file id to the download method shown below. The feature that these pieces make up is called Agent Skills.

```java
client.files().download(fileId);
```